Design training isn't needed to get strong results from Claude; being specific is what helps. A request such as "Design an internal tool for our ops team to review and approve content submissions" says what is being built and who will use it. Adding the arrangement and the information to show completes the four parts: goal, layout, content and audience. Those make up an effective prompt in Claude Design, where Claude follows up with clarifying questions when it needs more detail.